"Your reports" is the title of the list a smart reports delegate sees in Claude Enterprise, and it contains only the reports that delegate ran. Within Analytics, Smart Reports is the only thing delegates see. Clicking "New report" shows a "People in scope" menu limited to the groups, departments, or cost centers assigned to them. All of these start out selected, and the delegate can narrow the selection.